The infrastructure group at a robotics startup syncs Claude's Slack settings from version control. One channel fails on every run with `runner_pool_restricted`, and none of its other updates land.

That error from the Claude Tag API (beta, Claude Enterprise organizations only) concerns the environment setting. A restricted runner pool is an environment that only some members may use, and an organization owner chooses it in claude.ai. A request that clears such a stored environment returns `400`. One rejected setting also blocks the rest, because the API then stores none of the settings in the request.

The sync job should handle the refusal in two moves. It resends the other settings without the environment, so those changes can be stored. Then it reports the difference between the configuration and the channel's environment to an organization owner.